A scheduling tool for music teachers runs on AWS today, and its two founders are weighing a move to Google Cloud. Their agent clones the codebase and pushes fixes, and they want to know where that ability is offered.

GitHub access in Claude Managed Agents, which lets an agent clone and read repositories and create pull requests, is listed for three platforms:

- the Claude API
- Claude Platform on AWS
- Claude Models on Google Cloud (Anthropic managed)

The status is beta on all three, and the required beta header is `managed-agents-2026-04-01`. For the founders, both their current cloud and the candidate have a supported offering, provided the Google Cloud one is the Anthropic-managed platform named above. Moving would not change the feature's beta status.